`params.messages` is where a request in Claude's Message Batches API holds its PDF and its question. The user message's `content` list begins with a block of type `document`. That block's `source` has `type` set to `base64`, `media_type` set to `application/pdf`, and `data` set to the encoded file. A block of type `text` comes next and contains the question. In this Python fragment, `pdf_data` is the base64 string of the PDF.

```python
messages = [
    {
        "role": "user",
        "content": [
            {
                "type": "document",
                "source": {
                    "type": "base64",
                    "media_type": "application/pdf",
                    "data": pdf_data,
                },
            },
            {"type": "text", "text": "List the tables in this document."},
        ],
    }
]
```